The scope of `agent-memory-2026-07-22` is narrower than its name suggests. In the Claude Managed Agents beta, this header applies to requests sent to the memory store endpoints themselves, not to every operation that touches memory. Attaching a memory store to a session, for instance, is a session call, so it goes out under `managed-agents-2026-04-01`. The endpoint decides the header. On the memory store endpoints, including both headers returns a 400.